**Q: Claude Desktop shows "Your organization doesn't allow this SSH connection." A coworker got "Your organization's settings don't allow this connection" instead. Are these two different problems?**

They are one error reported in different places. The first wording is the error card's title. The second is how the connection test and the "Couldn't connect to" card report it.

Both come from `sshHostAllowlist`, the setting that lists the hosts SSH remote sessions in Claude Desktop may reach. On that device, the list is unset, is empty, or has no entry for the host or for one of its jump hosts (intermediate hosts on the way to the destination). The card's details say which case applies, so open **View details** before changing the configuration.